Access tokens take the place of API keys for one Compliance API task, which is reading a flagged message. The Compliance API has two key types, the Compliance Access Key from claude.ai and the Console Admin API key from the Claude Console, but that request uses neither. A tool that reads flagged messages should be set up to authenticate the read with an access token.